**Finding reminders in a logged Claude Code request**

After logging a request from a Claude Agent SDK session, open its `messages` array to locate the context Claude Code added, such as CLAUDE.md instructions or task list nudges. Check for two forms, because the format depends on the model. On some models the added context is its own message with the `system` role. Otherwise it sits inside a user message, enclosed in `<system-reminder>` tags. Both forms are system reminders, Claude Code's name for text it inserts into the conversation alongside your prompts.